**App tool names**

The name of an app tool, a tool registered in an MCP App's view for Claude to call, follows three rules. It uses only letters, digits, `.`, `_`, and `-`. It is no longer than 128 characters. It is unique within the view. A name such as `add_item` or `list.add-item` meets the character rule, while `add item` fails because of the space. Claude doesn't receive a tool whose name breaks a rule.